**Q: Our firm has its own slide formats, jargon and data vendors. How much of Claude for Financial Services are we meant to change?**

The agents and plugins in anthropics/financial-services are reference templates, meant to be tuned to how a firm works. Five kinds of change are suggested:

- Swap connectors by pointing `.mcp.json` at your data providers and internal systems.
- Add firm context by putting your terminology, processes and formatting standards into skill files.
- Bring your templates with `/ppt-template`, which teaches Claude your branded PowerPoint layouts.
- Adjust an agent's scope by editing `agents/<slug>.md` to match how your team actually runs the workflow.
- Add your own by copying the structure for workflows the repository hasn't covered.

The repository is file-based, in markdown and JSON, with no build step.